**Q: Is the `request-id` header enough for support to trace a Foundry call? It's the only identifier I log.**

Capture a second one as well. Claude in Microsoft Foundry puts request identifiers in the HTTP response headers for debugging and tracing, and a support request should carry two values: `request-id` and `apim-request-id`. The "apim" in the second name refers to Azure API Management. Supplying the pair helps support teams quickly locate and investigate your request across both Anthropic's systems and Azure's. Since both values arrive as response headers, update your logging to record `apim-request-id` next to `request-id`, and quote both when you contact support.